**MCP server shows as connected, no tools listed. What's missing?**

*It looks fine in Claude Code's `/mcp` view, but I get nothing from it.*

One possible cause is a sign-in. An MCP (Model Context Protocol) server can be connected and still need you to sign in before it lists its tools. Claude Code 2.1.359 (January 5, 2027) improved the `/mcp` command to say so when that is the case. On that version, open `/mcp` and look for a message that the connected server needs a sign-in. If you're on something older, the message isn't there; `claude --version` shows your installed release.